After moving Chromium into its own container, the developer of a permit-status checker wonders where her driver's methods now execute. She skips the SDK's built-in loop and produces results herself, and hopes that approach puts the work next to the browser.

The location is the same either way. In Claude's Python and TypeScript SDKs, the beta browser toolset can be run through the tool runner, which handles the agentic loop, or through `tool_result` (TypeScript: `toolResult`). Both execute the toolset in the process of the code that calls the API.

Her containerized browser therefore sees a different filesystem from the toolset, and the rules for remote and hosted browsers apply, even though she owns both containers. The SDK can't detect this. She should keep `file_upload` off unless her driver checks upload paths where the browser runs, and have the browser refuse downloads unless its host has the confined download setup.